Every morning, a task that Jonas scheduled gathers project updates through a connected tool, and every morning he has to approve the same tool again. He has taken to sitting at his desk at eight just to click the button.

Claude Desktop on 3P offers a standing approval for this case. On a scheduled task, the approval prompt for an MCP tool that has no `toolPolicy` entry, meaning the administrator set no rule for it, can offer an option that lasts across runs. It reads **Allow for all scheduled runs** in the Claude tab and **Always allow** in the Code tab. After Jonas picks it, later runs of the task use the tool without asking.

The option depends on administrator settings. With `mcpScheduledTaskApprovalLifetimeDays` unset, it appears only while `mcpPersistentAlwaysAllowEnabled` is `true`, and at `0` it isn't offered.